**Q: Our staff already log in to the Claude app with their work accounts. If we put our MCP server at a public URL, isn't it covered by that login?**

No. Signing in to the Claude app does nothing to protect the MCP server itself. Once the server sits at a public URL, anyone who finds that URL can call its tools from a script and never go through Claude. The server needs its own sign-in, formally called authentication, and you should decide who can use it before you host it. Take a server that books meeting rooms for staff: without its own sign-in, an outsider with the URL could call the booking tools directly. An API key blocks outsiders, and OAuth also tells your tools which person is using Claude.